The managing editor of a trade magazine is an Owner on its Team plan and has already restricted extensions in Claude Desktop. A reporter asks for one to be approved, and another is no longer wanted.

Both changes happen in the desktop extension allowlist, which Owners and Primary Owners of Team and Enterprise plans can edit after enabling it. To add the reporter's extension:

1. Go to Organization settings > Connectors and select the "Desktop" tab.
2. Click "Browse extensions" to see the available extensions.
3. Select the extension.
4. Click "Add to your team".

The extension then appears in the allowlist. To drop the unwanted one, the editor clicks the "..." button and chooses "Remove from allowlist."